**Five wrong assumptions about async tools**

Async tools is a session setting in Claude Managed Agents (beta, header `managed-agents-2026-04-01`) under which an agent makes tool calls from short scripts that it writes and keeps working while they run. These beliefs lead to broken clients.

**"I can switch it on when a session turns out to be slow."** The setting exists only at creation, as `async_tools` with the value `{"type": "enabled"}` (`asyncTools` in Java and PHP, `AsyncTools` in C# and Go). It can't be changed afterward. It also reaches past the primary thread to subagents and workflow run threads.

**"I'll add a spending limit if costs climb."** Async tools can raise runtime and token costs, and a session budget can't be attached later. It belongs in the request that creates the session, with its amount in cents.

**"An idle event or a webhook will tell me about each call."** Neither is guaranteed. Other work can keep the session `running`, and then no `session.status_idle` or webhook for the call may ever come. Keep an event stream open and respond to the event of each call.

**"A pending approval freezes the agent."** It holds one call. The agent's remaining work proceeds while that call waits on the client, which matters whenever an approval is meant to hold back an action.

**"A `running` session means that the agent is still active."** A model refusal or an error can stop the agent while its scripts remain open, and the open scripts can be what keeps the status at `running`.